**What stops someone on my team from calling a model that stores data from our ZDR account on Amazon Bedrock?**

The account's retention mode. Set to `none`, it makes Amazon Bedrock block any model that would store requests or responses. Set it in each AWS region that you use, only in accounts that have zero data retention (ZDR), and only after checking your models.

Two exceptions apply. If the account or project serves Claude Fable, leave the mode alone and contact your Anthropic account team, because `none` can block Claude Fable. If you set up the account or a project for Enterprise Frontier Safeguards, ask the account team before changing its mode.